**I run a small shop, and honestly half my morning goes to clicking around dashboards and putting together reports. What is the ShipBob connector for Claude supposed to change about that?**

According to ShipBob's listing in the Claude marketplace, the ShipBob connector lets a merchant manage fulfillment operations and get answers about them in seconds, without opening a dashboard. You put a question to Claude and receive the data you would otherwise have built a report to see. ShipBob also says you can manage orders and inventory without switching tools. These are ShipBob's descriptions of its own connector, which works by giving Claude live access to the orders, inventory, products and shipments on your ShipBob account.